According to the cookbook-audit skill in anthropics/claude-cookbooks, Anthropic Cookbooks are neither comprehensive explanations nor reference docs. They do not teach transformer architecture or probability theory, since their users are busy, in the midst of learning or building, and want to solve the problems they face today. They also do not exhaustively document every parameter, and they link to the appropriate resources in Anthropic's documentation as needed.